**Q: Quick way to see how much memory and CPU a Claude Code slash command uses?**

Use two terminals, as the plugin-dev command-development testing guide in anthropics/claude-plugins-official describes for resource usage testing. Start Claude Code in debug mode in the first, and watch its processes in the second:

```bash
# In terminal 1:
claude --debug

# In terminal 2:
watch -n 1 'ps aux | grep claude'
```

With both running, execute the slash command you are testing and follow the process listing while it works. The guide names three things to observe: memory usage, CPU usage and process count.